**Test plan: covering every supported setup of the Claude Files API**

An internal Python library wraps the Files API, which stores uploads and identifies each by a `file_id`. The team wants one integration test for each supported combination of platform and API. Two APIs can use stored files: the Messages API, where the `file_id` goes in a content block, and Managed Agents, where files are mounted in a session's sandbox or referenced in a `user.message` event.

```python
FILES_API_CASES = [
    ("Claude API", "Messages API"),
    ("Claude API", "Managed Agents"),
    ("Claude Platform on AWS", "Messages API"),
    ("Claude Platform on AWS", "Managed Agents"),
    ("Claude Models on Google Cloud (Anthropic managed)", "Messages API"),
    ("Claude Models on Google Cloud (Anthropic managed)", "Managed Agents"),
    ("Microsoft Foundry (hosted on Anthropic)", "Messages API"),
]
```

*Why seven cases and not eight.* The Claude API contributes two, since the Files API is Available there for the Messages API and for Managed Agents on all models. Claude Platform on AWS contributes the same pair with the same status and model coverage, and so does Claude Models on Google Cloud (Anthropic managed). Microsoft Foundry (hosted on Anthropic) adds only one: the Messages API, Available for all models. Managed Agents has no Files API entry on that platform.

*Why the list has no model column.* Platform and API determine Files API support, and the model does not. All seven combinations cover every model, so swapping `claude-sonnet-5-5` for `claude-haiku-4-5-20251001` neither adds nor removes a case.

*What still needs a model-specific test.* File types do. Referencing a `file_id` in a Messages request works on models that support that type. Images are supported on all current Claude models, while PDFs and other code execution file types have their own model support.